**Comparison: document tools and template tools in the SignWell MCP server**

The SignWell Model Context Protocol (MCP) server, listed as a plugin in the Claude marketplace, has 14 tools. Twelve of them are split evenly between documents and templates, six each, and the remaining two are file tools. The two groups of six are the same size, but their names match only in part.

| Name pattern | Document tool | Template tool |
|---|---|---|
| create | `document_create` | `template_create` |
| list | `document_list` | `template_list` |
| get | `document_get` | `template_get` |
| update | none listed | `template_update` |
| delete | none listed | `template_delete` |
| create document | none listed | `template_create_document` |
| send draft | `document_send_draft` | none listed |
| send reminder | `document_send_reminder` | none listed |
| completed PDF | `document_completed_pdf` | none listed |

Three endings are shared. Both groups have a create tool, a list tool and a get tool, which accounts for half of each group.

The other three tools on each side have no counterpart. On the document side they are `document_send_draft`, `document_send_reminder` and `document_completed_pdf`. On the template side they are `template_update`, `template_delete` and `template_create_document`. In the SignWell tool list, then, "update" and "delete" occur only in template tool names, while "send" occurs only in document tool names.

One name mentions both kinds of object: `template_create_document`. It carries the `template_` prefix and counts as one of the six template tools.